An ERP administrator searches for a ledger account by its number and gets two results, one a real account and one a department. This is a known trap, and the tres-erp-rule-suggestions skill of the TRES Finance plugin for Claude Code has an instruction for it. When looking up accounts, Claude is told to always exclude three non-account types: `subsidiary`, `netsuite_class` and `netsuite_department`.

The reason is that the same internal ID can exist for both an account and a non-account entity, so the ID alone does not tell them apart. The skill's chart of accounts query returns `name`, `value` and `type` for each entry, so the administrator can discard any entry with one of those three types and keep the account.